**Finding information on the Amazon and Anthropic strategic collaboration**

Amazon and Anthropic have a strategic collaboration, and the place to read about it is a press release. The Claude Help Center, Anthropic's support site at support.claude.com, has an article on the subject, but that article serves only as a pointer.

1. Open the Claude Help Center and go to the collection named Amazon Bedrock. A collection is a group of help articles on one topic.
2. Choose the article titled "How do I learn more about Amazon and Anthropic's strategic collaboration?", which is dated March 16, 2026. Its address is https://support.claude.com/en/articles/10280779-how-do-i-learn-more-about-amazon-and-anthropic-s-strategic-collaboration.
3. Read the body, which is a single sentence: "Learn more by viewing this press release."
4. View the press release for information about the collaboration itself.

The article does not describe the terms, scope or history of the relationship between the two companies, so anyone who needs those points should take them from the press release and not from the Help Center page.

A reader whose real goal is to use Claude through Amazon Bedrock has a different question. The Help Center handles it in a separate article, "How do I get access to Claude in Amazon Bedrock?", which appears among the related articles listed below the collaboration article.